**Q: What do people actually use session-to-session messaging in Claude Code for?**

It fits whenever one session holds something another needs in the middle of a task. Four cases are common with Claude Code's cross-session messaging:

- **Handing over a finding:** one session hits a breaking change or makes a decision, and Claude summarizes it for the session working on the affected area.
- **Parallel worktrees:** sessions on the same repository in separate worktrees hear what landed.
- **Long-running work:** a migration or test run reports back, or you ask it for status.
- **Other machines:** you reach a session on another machine or in the cloud.

Claude can also ask a session for a single notice when it next goes idle or exits, but only if that session is on this machine.